**Q: HIPAA is enabled on our Claude Enterprise plan, but our Primary Owner hasn't applied the local-mode configuration yet. Can my developers point Claude Code at PHI in the meantime? And Cowork?**

Cowork: no. Until the Primary Owner applies the HIPAA configuration to Claude Code (local mode) and Cowork (local mode), Cowork is available but not covered under your Business Associate Agreement (BAA).

Claude Code depends on zero data retention (ZDR). With ZDR enabled, it's covered; ZDR is offered on qualified accounts only. Without ZDR, Claude Code is usable but uncovered, just like Cowork. Keep protected health information (PHI) out of any product that isn't covered. Local mode means Claude Code in the terminal or Claude Desktop's Code tab, and Cowork in Claude Desktop.